**Python snippet for fitting a 1920x1080 desktop into the 1,568 px / 1.15 MP limits?**

For computer use on models earlier than Claude Opus 4.7, take the smallest of three values: 1.0 (so small screens aren't enlarged), the long-edge ratio, and the square root of the pixel ratio.

```python
import math

width, height = 1920, 1080
scale = min(1.0, 1568 / max(width, height), math.sqrt(1_150_000 / (width * height)))

screenshot = capture_and_resize(int(width * scale), int(height * scale))


def execute_click(x, y):
    perform_click(x / scale, y / scale)
```

`capture_and_resize` and `perform_click` stand for your own capture and mouse functions. Here `scale` is about 0.745, giving a 1429x804 image. Dividing Claude's coordinates by `scale` returns them to screen space before the click. Claude Opus 4.7 and later have higher limits and should be sized by visual tokens instead.